**I inherited a config containing `anthropic.claude-haiku-4-5-20251001-v1:0`. The `-v1:0` tail looks like junk. Can I trim it?**

Leave it in place, because it belongs to the ID. On Amazon Bedrock's `bedrock-runtime` endpoint, Claude models from before the 4.6 generation have dated IDs in this format:

```text
anthropic.claude-{name}-{major}-{minor}-{YYYYMMDD}-v1:0
```

Your string is the ID for Claude Haiku 4.5 and matches that format exactly. What it needs is an addition at the front: to call these models you put an inference profile prefix, such as `global.` or `us.`, before the ID. The API model IDs list for Amazon Bedrock (`bedrock-runtime`) has the details on prefixes.